**A conversation between two engineers about a thin draft**

*Ines has drafted a preserved-thinking migration report for a research agent that runs Claude Fable 5.1 on the Claude API. Tomas is reading it.*

**Tomas:** You open on the fix. What does the reader know about the setup?

**Ines:** That Claude Fable 5.1 ties each thinking block to the conversation before it, and that our client-side compaction rewrites that conversation.

**Tomas:** Start with five things: scope, traffic classes, platform and model, enforcement status, and the quality bar. Platform matters because availability of the opt-in controls for preserved thinking is a per-platform question.

**Ines:** Then the baseline. I wrote that conversations first break around turn 14.

**Tomas:** Give that turn as a median plus a range. Add the share of conversations with a break, and the replayed-thinking coverage, which tells us how much of the slice sent thinking back at all.

**Ines:** My change moves us to server-side compaction. Will the check accept that?

**Tomas:** It honours the platform's compaction and context-editing shapes. On-demand compaction is one of them, but it is in beta as `compact-2026-09-04`, so write that condition down. Without that beta, keep-tail or background compaction has no natural append-only form.

**Ines:** How do I label the change? I haven't applied it.

**Tomas:** You have three choices. It is "applied and measured" once you hold before-and-after numbers, and "proposed" when you can only state the expected effect. If it affects behavior and we have no eval, the tag is "needs an eval".